**Q: We've run multi-agent setups for a while and some splits clearly hurt us. Which kinds of work should stay inside one agent?**

Anthropic's article "Building multi-agent systems: When and how to use them" names three problematic boundaries for splitting work. Sequential phases of the same work are one: planning, implementation and testing of the same feature share too much context. Tightly coupled components are another, because components that require constant back-and-forth belong in the same agent. The last is work requiring shared state. If agents would need to frequently synchronize their understanding, the article says they should remain together.